**Identity provider** is the setting on an app's **Client authentication** tab, in the Claude Console, that names the issuer signing your back end's tokens for signing in with Claude (beta). AWS, Google Cloud, and Kubernetes are examples, and **Register a new issuer** adds one. The provider issues client assertions: short-lived JWTs proving that a request to `auth.claude.com` comes from your app. A different OpenID Connect (OIDC) provider can act as a federation issuer if it lets you set the JWT's audience.